`.create(...)`, `.retrieve(id)` and `.list()` are the methods found under `client.userProfiles` in the Claude API TypeScript SDK. The first creates a user profile, the second fetches one by its id, and the third lists profiles. The namespace is non-beta, and the calls are written as `client.userProfiles.create(...)`, `client.userProfiles.retrieve(id)` and `client.userProfiles.list()`. A profile id that comes back can be passed as `user_profile_id` on `client.messages.create`.